Arjun, an infrastructure engineer, is drawing a diagram of how Claude will talk to Vercel. He has sketched the access token as an environment variable inside the sandbox where Claude works, because that is how his own scripts carry tokens, and he asks the admin to confirm.

The diagram needs a change. With the Vercel connector in Claude Tag, a component called the Agent Proxy injects the credential at the network boundary, outside the sandbox. The admin enters the token once, in the "Claude's access token" field of the connect form under Organization settings > Claude Tag > Claude's connectors, where Allowed websites is preset to `api.vercel.com`. Arjun should draw the Agent Proxy at the network boundary, outside the sandbox box, and mark it as the point where the Vercel credential is added to Claude's calls to Vercel's HTTP API.